During a screen-shared demo, a sales engineer notices a string, `basket_abc123`, sitting in the chat transcript where the whole audience can read it. Afterward he asks the developers whether the redesign opened a new kind of hole.

The string is an explicit state handle, a server-minted identifier that replaces session state in the Model Context Protocol (MCP) under SEP-2567 (created 2026-03-11, Final status). Handle exposure is the SEP's main security consideration. Handles end up in places session IDs did not: chat logs, subagent prompts, copy-paste buffers, and potentially other users' screens.

The SEP calls this a change in exposure surface, not a new class of vulnerability, because session IDs were already capability-bearing in practice. What the audience could do depends on the server. An authenticated server that validates `(handle, auth_context)` on every call is unaffected. On an unauthenticated server, an exposed handle grants access for its lifetime.